**Sharing with neighbors who don't use Claude**

Lucia, secretary of a residents' association, made an interactive map of recycling points in Claude on her Pro plan. Most of her neighbors have no Claude account and won't create one.

The setting that fits is "Anyone with the link." Most Claude artifacts shared this way open without an account or sign-in. She opens the artifact, clicks "Share," picks that option in the menu that shows who can open it, and copies the link. Some artifacts show part or all of their content only after the visitor signs in, so she should try the link while signed out.

The other routes require signing in to Claude. That applies to an artifact shared with specific people, and on Team and Enterprise plans an artifact shared with the whole organization opens only for people signed in to that organization. Legacy artifacts have separate rules.